# Troubleshooting: surprises after updating to Claude Code 2.1.287

These entries cover changes released in Claude Code 2.1.287 on October 1, 2026. MCP servers are external servers that supply tools to Claude Code through the Model Context Protocol.

**An MCP server stopped connecting.**
Cause: the release added URL prompts from MCP servers on the 2025-11-25 protocol, which a server can use, for example, to have you sign in.
Fix: if a server no longer connects after the update, put this line in that server's MCP config entry:

```json
"bareElicitationCapability": true
```

**All of one server's tools are now deferred.**
Cause: check whether the server's config sets `alwaysLoad: false`. Version 2.1.287 changed that setting so that every tool from the server is deferred behind tool search. This is the intended behavior of the setting.

**A startup warning on Windows says Claude has no shell tool.**
Cause: the Bash tool is denied, and the denial also turned off the PowerShell tool. The release added a Windows startup warning for that case.
Fix: review the rule that denies Bash and decide whether leaving Claude with no shell tool is what you meant.

**Screen reader mode no longer pauses before writing a line.**
Cause: screen reader mode used to pause with the cursor at the start of a line before writing new or changed text. Version 2.1.287 removed the pause.
Fix: to bring it back, set this variable:

```
CLAUDE_AX_PREPARK_MS=50
```